**Q: Stored TRES Finance rollup rules come back in snake_case with `balance_factor` as -1 or +1, so I assume that's the format the preview query wants too?**

That assumption is mistaken. The tres-rollup-review skill in the TRES Finance plugin for Claude Code passes a candidate's rule object verbatim as `$rule` to `subTransactionRollupRulePreview`, and that object has the same camelCase shape as the create mutation. It carries `internalAccountId` and `assetId`, along with `platform`, `balanceFactor` and `fees` given as enum names such as `OUTFLOW` or `ONLY`. Any `methodIds`, `subtxType`, `minAmount`, `maxAmount` or identifiers on the rule go in as well. With placeholders for the values, it looks like this:

```json
{
  "internalAccountId": "<wallet id>",
  "assetId": "<asset key>",
  "platform": "<platform enum name>",
  "balanceFactor": "OUTFLOW",
  "fees": "ONLY"
}
```